**Q:** Upper limit on mounts in srt on Linux?

**A:** Roughly 3000. Anthropic Sandbox Runtime (srt) enforces Linux filesystem rules with bubblewrap bind mounts, and bubblewrap parses at most 9000 arguments, which works out to about 3000 mounts. A profile that goes past that limit fails with an error at wrap time, the point where srt turns your command into its sandboxed form. The same wrap-time failure happens when the command is too long to fit in one argument by itself, independent of how many mounts the profile has.